SFTP and the login shell on a host have to see the SSH user's home directory at the same path for the SFTP-based features of a Claude Desktop SSH remote session, such as file attachments and previews, to work. An administrator configures the SSH server to make the two paths match when the app's notice about disabled features says "let SFTP reach your home folder". Finish by having the user close Claude Desktop, launch it again, and open a fresh session.